**Making the matrix match what auditors will walk**

A risk and control matrix needs to line up with the process that auditors will walk, and the prior-year narrative is not the anchor for that, even when it sits in the working folder. In Claude Cowork, the opening words of the prompt steer Claude toward present-day operations. Beginning with "Here's how this process actually runs" does this, and the technique is known as starting from the current state.